**Assign access on a Claude Tag connector's page**

**Assign access** is the area of a connector's page in the Claude Tag admin settings (`claude.ai/admin-settings/claude-tag`) that sets where Claude can use that connected service in Slack. Reach it by opening the connector from the **Claude's connectors** tab under **Claude's access**. To cover a channel that lacks the connector, either pick the credential in the **Access** column of the channel's workspace, or select **Add place** to add the channel itself. Finish by selecting **Save changes**. A connector held by a bundle is handled differently, through the bundle's **Where it applies** list.